**If Claude Opus 5.6 is unavailable we drop to Claude Sonnet 5.6. Same generation, so the reasoning survives?**

Not in that direction. No other model reads Claude Opus 5.6's thinking blocks, Claude Sonnet 5.6 included, so that fallback is a downgrade and the reasoning is left out of the request. The reverse works: Claude Opus 5.6 reads Claude Sonnet 5.6's blocks and is the only other model that does. Every other move away from either model loses the thinking. For incoming conversations, both models read blocks from Claude Opus 5.5, Claude Sonnet 5.5, Claude Haiku 5.5, Claude Opus 5 and earlier Opus, Sonnet and Haiku models. Claude Opus 5.6 additionally reads Claude Fable 5.2 and Claude Mythos 5.2.